**What it takes to go from AI pilots to organization-wide adoption in life sciences**

A life sciences organization whose AI pilots have succeeded needs three things before adoption can reach the whole organization, according to Anthropic. Governance has to grow with adoption and keep protecting patient safety and compliance. Centers of excellence have to exist, with scientific domain experts on them. Training has to be structured and produce real capability. Anthropic sets out this list in Step 3, "Scale impact," of its Enterprise AI Transformation Guide for Life Sciences.